**When does adopting EFS require a brand-new organization rather than one we already have?**

For a company that has or needs a Business Associate Agreement (BAA), the deciding factor is Legacy Zero Data Retention (ZDR).

If the company has Legacy ZDR, Enterprise Frontier Safeguards (EFS, in beta on Claude Platform) runs in a new organization. That holds whether or not the BAA coverage relies on Legacy ZDR. Contact your Anthropic account team about the new organization before you accept the terms.

If the company has no Legacy ZDR, a new organization isn't specified. EFS runs in an organization that has no protected health information (PHI) in any of its workspaces, and PHI workloads run in a separate organization with HIPAA readiness turned on.